**One field, several spellings: `access_type` across Claude SDKs**

*Asked by a polyglot team:* We have Java services, a C# tool and CLI scripts. For customers who apply to Anthropic for Enterprise Frontier Safeguards (EFS), what do we set when creating the user profile in each?

*Answer:* The value is `application` everywhere, and the field's name changes:

| Where | Name |
| --- | --- |
| Default | `access_type` |
| Java, PHP | `accessType` |
| C#, Go | `AccessType` |
| CLI | `--access-type` |

Two conditions apply in every language. Create the user profile only if the customer doesn't have one yet. If the customer serves Claude to their own customers, use two user profiles for them.